**Deciding Whether Go LSP (gopls) Fits a Go Project**

Go LSP (gopls) is a Claude Code plugin built around gopls, the official Go language server. Three checks show whether it matches a given project.

**Check the project layout.** The plugin supports Go modules, multi-module workspaces and GOPATH modes. A project built as one module, one that spans several modules in a workspace, and one that uses GOPATH are all covered.

**Check the kind of help needed.** Four capabilities are offered for Go projects, and each answers a different need.

| Need | Capability the plugin provides |
|---|---|
| Moving around the code | Intelligent code navigation |
| Seeing problems as they arise | Real-time diagnostics |
| Finishing code being written | Code completion |
| Restructuring existing code | Automated refactoring |

**Check the way of working.** According to the plugin's marketplace listing, Claude draws on gopls once the plugin is installed. It uses the language server to understand the Go codebase, to navigate between definitions and references, to identify issues and to suggest refactorings. The developer asks for Go tasks in plain language. The listing gives two sample requests: "find all references to this function", which is a navigation task, and "refactor this struct", which is a refactoring task.

A Go project in one of the three supported modes, with needs among the four capabilities above, falls within what the plugin describes itself as covering.